An IT automation specialist has a scheduled Claude Code job that should read a spreadsheet from a network path. The job runs in `dontAsk` mode, which denies tool calls that would otherwise prompt. She added an allow rule, then a `PreToolUse` hook, and the read is still refused.

Neither tool can help here. In `dontAsk` mode, an allow rule or `PreToolUse` hook can't approve:

- Recognized `rm` and `rmdir` critical-path removals, such as `rm -rf /` and `rm -rf ~`
- Reads from a network path
- The first file transfer from your computer to each supporting connector other than Google Drive, Gmail, and Microsoft 365
- Subscriptions to MCP events

File reads inside the working directories do run in `dontAsk` mode without approval, so she can place a local copy of the spreadsheet in the job's working directory.